`permissions.blockReadsOutsideWorkingDirectories` is a Claude Code permission setting whose reach grew in version 2.1.327. With that release it asks about more Bash commands in bypass mode and in auto mode, and it denies some commands in auto mode. It also refuses more Bash commands that name a path covered by a Read or Edit deny rule; for those commands it previously asked for permission.